When a team settles a question in a chat thread and the same decision also shows up in an email, a summary drawn from both tools could list it twice. One entry is the intended result. Collapsing such cross-source repeats is among the instructions given to Claude by the digest skill, the component of Anthropic's Enterprise Search plugin that generates daily or weekly overviews of activity across a user's connected sources.